# Design note: logging token counting errors by HTTP status

A service that calls the Claude API's beta `POST /v1/messages/count_tokens` endpoint can meet 28 endpoint-specific error codes across five HTTP statuses, in addition to the general HTTP errors. Because 22 of the codes share status 400, our logs record both the status and the value of `error.details.error_code`.

**Status 400**

| Area | Codes |
|---|---|
| Compaction | `compaction_block_ambiguous`, `compaction_block_misplaced`, `compaction_content_mismatch`, `compaction_nothing_to_summarize`, `compaction_signature_invalid`, `compaction_tool_changes_mismatch` |
| Resumption of a paused turn | `resumption_request_changed`, `resumption_token_invalid`, `resumption_token_required`, `resumption_token_unusable` |
| Tools and MCP servers | `available_tools_limit_exceeded`, `tool_name_conflict`, `tool_reference_unresolved`, `mcp_server_name_invalid` |
| Request body and media | `request_body_encoding_invalid`, `request_body_encoding_unsupported`, `request_json_values_limit_exceeded`, `document_text_limit_exceeded`, `media_processing_failed` |
| Organization | `organization_on_hold`, `organization_url_fetch_disabled`, `claude_code_key_creator_not_member` |

**Status 403** has two codes, `organization_mcp_servers_disabled` and `organization_media_urls_disabled`.

**Status 413** has one, `request_body_too_large_after_decoding`.

**Status 429** also has one, `enforced_spend_limit_reached`.

**Status 529** has two, `compaction_unavailable` and `resumption_token_check_unavailable`.

A code's prefix does not determine its status, so the logger never derives one from the other. Among the four codes beginning with `organization_`, two are 400 and two are 403. Compaction, which summarizes a conversation into a single block, has six codes at 400 and one at 529. The resumption group splits the same way, with four at 400 and one at 529. Of the three codes beginning with `request_body_`, the two encoding codes are 400, while the size code is 413.